Noah, a technical writer helping to test an internal Q&A agent, keeps reshaping its drafts into the format his team prefers: a short answer, then steps, then a link. He also reads every line with equal suspicion, because nothing tells him which parts are shaky.

Two habits improve drafts from Claude in Cowork. For format, Noah drops an example he likes into the working folder, the folder of reference files Claude has access to, and Claude matches its structure and voice. For review, he adds one line to the prompt:

```
flag anything you're not confident about
```

With that instruction included, he knows where to look first when he goes through the draft, and can begin with the parts Claude flagged.